**Q: Which iOS simulator actions in Claude Code Desktop can still prompt after I've allowed a device, and why those?**

A: Unless strict sandbox mode blocks them, three actions follow your session's permission mode. Opening a URL on the device, such as a deep link or a page in Safari, is one, because a URL can carry data off the device. Building the app is another, because `xcodebuild` runs your project's build scripts on your Mac, though checking on a build already in progress doesn't prompt. The third is installing and launching, because Claude can run any app it names, not only the one you're building.

The iOS Simulator pane is a macOS public beta (Pro, Max, Ultra, Team, Enterprise), unavailable with third-party providers or an Enterprise HIPAA configuration.